**A bucketed query that only ever sent a start time**

Some Claude Enterprise dashboards send `starting_at` and a bucket size to the legacy `usage_report` or `cost_report` and leave the end open, which those endpoints permit. They also permit per-minute buckets over a range of up to 31 days. Neither habit transfers to the beta Usage and Cost Analytics API. Per-minute (`1m`) requests there are capped at a 24-hour span, so longer ranges take several requests. And whenever `time_bucket_width` is set, whatever its value, the end of the range is required in `ending_at`.